**Access to `mcp-proxy` equals access to the MCP servers**

`mcp-proxy` serves as the proxy inside a Claude Enterprise MCP tunnel stack, and it does not authenticate whoever calls it. Any process able to reach it can therefore reach your MCP servers. On Docker Compose, three measures keep other processes away:

- The Compose file contains no `ports` entries.
- No other container is attached to the Docker network that Compose creates.
- Only a limited set of people can run processes on the host.